**How a Managed Agents session refers to the agent it runs**

A developer who keeps editing an agent may want some sessions to follow the newest definition and others to stay on a known one. Claude Managed Agents (in beta) handles both cases, plus a third, through a single CreateSession field. Passing just the ID string picks up the latest version. Passing `{type: "agent", id, version}` names a particular version. Passing `{type: "agent_with_overrides", id, version?, ...}` starts from the stored agent and changes parts of it for one session. All three go in the `agent` field.

```json
{
  "agent": { "type": "agent", "id": "agent_def456", "version": 4 },
  "environment_id": "env_abc123"
}
```